Claude for Foundation Models is a beta Swift package with a narrow public surface: the provider conformance for Apple's Foundation Models framework, plus types that configure that provider and report on it. Examples of those types are `ClaudeLanguageModel`, `ClaudeModel`, `AuthMode`, `ClaudeServerTool`, and `ClaudeServerToolActivity`. The package is not a general-purpose client for the Messages API. Direct Messages API access in another language comes from the Client SDKs.